**Reference: the tools in the Isometric plugin for Claude**

The Isometric plugin, listed in the Claude marketplace under the tagline "Agentic certification for the industrial economy," comes with 13 tools. The listing gives their names in alphabetical order. Sorting them by shared prefix makes the set easier to remember.

| Prefix | Count | Tool names |
|---|---|---|
| `protocols_` | 4 | `protocols_analyze`, `protocols_get_content`, `protocols_get_metadata`, `protocols_list` |
| `isometric_docs_` | 2 | `isometric_docs_get`, `isometric_docs_list` |
| `openapi_documents_` | 2 | `openapi_documents_get_object`, `openapi_documents_list_objects` |
| `skills_` | 2 | `skills_get`, `skills_list` |
| no shared prefix | 3 | `how_to`, `me`, `submit_feedback` |

The counts add up as 4 + 2 + 2 + 2 + 3 = 13.

The protocol group is the largest. It is the only family with two separate "get" tools, one ending in `_content` and one ending in `_metadata`, and the only one with an `_analyze` tool. Each of the other three prefixed families is a pair made of one "get" name and one "list" name. In the OpenAPI pair the names run longer: `get_object` is singular, while `list_objects` is plural.

Isometric can be added to Claude from its listing at claude.com/marketplace/plugins/isometric, using the "Add to Claude" link on that page.